Priya runs IT for a regional theatre company. Her Terraform configuration holds an Anthropic identifier for a chat channel where Claude works, and a colleague asks which channel and workspace that is in Slack's own terms.

The Anthropic Terraform provider answers this through the `anthropic_beta_claude_tag_slack_channel` data source, which reads a Slack channel set up for Claude Tag. Its read-only `slack` block holds Slack's own identifiers for the channel. `channel_id` starts with `C` or `G`, as in `C0456EFGH`. `workspace_id` identifies the workspace the channel is in and starts with `T`, as in `T0123ABCD`. Both differ from the data source's `id`, which starts with `slch_`.

```hcl
data "anthropic_beta_claude_tag_slack_channel" "box_office" {
  id = var.channel_id # starts with slch_
}

output "slack_channel" {
  value = data.anthropic_beta_claude_tag_slack_channel.box_office.slack.channel_id
}

output "slack_workspace" {
  value = data.anthropic_beta_claude_tag_slack_channel.box_office.slack.workspace_id
}
```